Hermoso SEO & AI Search, a plugin in the Claude marketplace, includes two ways of checking visibility, according to its listing. First, it shows whether AI assistants name, cite or recommend a brand for the questions that the brand's buyers ask. Second, it can audit any page, and the audit covers both search and AI answers, that is, the replies that AI assistants give to questions.